`comments_status` in the Compliance API's Security posture results schema tells how to read a `null` attestation `comment`. `not_permitted`: the key has neither `read:compliance_user_data` nor `read:org_audit`, so every `comment` and `attested_by` is `null`. `requires_organization_key`: the key was not created in the organization, as with a parent organization key, and retrying does not help. `available`: comments were read, so `null` means none or saved moments ago. `not_enabled`: the endpoint returns no comments for the organization. `unavailable`: reading failed; a later request might succeed, though some causes last until the customer acts. Further values may be added, and an unknown one is read as `unavailable`.